**I've used Claude Code for months and always assumed everything I pick in `/config` lands in `~/.claude/settings.json`. I changed my output style and it isn't in there. Where did it go?**

Look in `.claude/settings.local.json`, the project local file inside your project. The `/config` menu in Claude Code writes to three different files depending on the option:

* Most options go to `~/.claude/settings.json`, your user settings file.
* The output style goes to `.claude/settings.local.json`.
* The global config options go to `~/.claude.json`.

Your assumption holds for most of the menu, then, but output style and the global config options are exceptions. The project local file applies only to you, in that one project.